Anthropic doesn't watch indefinitely for a failed customer-managed encryption key to come back. It waits for a request that uses the key successfully, and it stops waiting when no request uses the key within about a day of the last refusal. In that case the recovery notice from Claude API organization webhooks (beta) might never be sent. With steady use, roughly one Messages API request per minute in every workspace that has the key, expect the notice about 30 minutes after the key is usable again, or later on less traffic. Its event type is `external_key.recovered`, and it follows `external_key.failed`.